**Our backend already calls these fields `search` and `replacement`. Can I redefine Claude's text editor tool so it sends those names in place of `old_str` and `new_str`?**

No. With other tools on the Claude API, you provide the input schema (the description of the arguments Claude sends), so the names are yours to pick. The text editor tool, `str_replace_based_edit_tool` with type `text_editor_20250728` for Claude 4 and later models, works differently: its schema is built into Claude's model and can't be modified.

A `str_replace` call therefore uses `command`, `path`, `old_str` and `new_str` in its `input`. Your application writes the code that handles each call, so that code can read `old_str` and `new_str` and hand them to your backend under whichever names it expects.